Someone who wants to run penetration tests with NodeZero, study exploits and check fixes from within Claude can look in the Claude marketplace. The entry that covers those jobs is summed up by the line "Run NodeZero pentests, analyze exploits & verify fixes," and it belongs to the Horizon3 NodeZero plugin. Installation starts from the button labeled "Add to Claude" on the page at claude.com/marketplace/plugins/horizon3-nodezero.